# How to make the remote Microsoft 365 connector read-only

Claude Desktop on 3P reaches Microsoft 365 through an Anthropic-hosted connector whose permissions are held by an Entra app named **M365 MCP Server for Claude**. Removing the app's write scopes, the Microsoft Graph permissions such as `Mail.Send` and `Files.ReadWrite.All`, stops write actions.

**Before you start.** You need the Cloud Application Administrator or Application Administrator role in Microsoft Entra. A tenant-level revocation also switches off the matching write actions for claude.ai users in the same tenant, so tell them too.

**Steps**

1. In the Microsoft Entra admin center, open **Enterprise applications** and remove the application type filter beside the search box.
2. Search for **M365 MCP Server for Claude** and open it.
3. Under **Permissions**, open **Admin consent**. This tab lists what is approved tenant-wide; if it shows no write scope, none is approved for the tenant.
4. In the Microsoft Graph list, select a write scope, then **…**, then **Revoke permission**, and confirm. The scope leaves the tab. Repeat for every write scope.
5. Switch to **User consent**, which lists grants held by individual users. These cannot be revoked from the admin center. Remove any write scope found here with Microsoft Graph or PowerShell, following Microsoft's "Review permissions granted to enterprise applications".
6. Where the tenant lets users consent for themselves, require assignment on the connector app so that approving its permissions takes an administrator.

**What users see afterward.** The write tools are still listed in Claude Desktop, but calls to them fail. Taking them out of sessions is a separate job: block them in Claude Desktop with `toolPolicy`.